Solvers of a daily crossword app say the clues felt sharper last month. The developer wants to rerun a few puzzles with revision 4 of the clue-writing assistant and compare the output, but her Go code passes only an identifier, with nowhere to say which revision she means.

Agents in Claude Managed Agents are versioned, and a session can ask for a specific version. She replaces `OfString` in `anthropic.BetaSessionNewParamsAgentUnion` with the typed `OfBetaManagedAgentsAgent` variant, which carries both an ID and a version:

```go
agentRef := anthropic.BetaSessionNewParamsAgentUnion{
    OfBetaManagedAgentsAgent: &anthropic.BetaManagedAgentsAgentParams{
        ID:      agent.ID,
        Version: anthropic.Int(4),
    },
}
```

`agentRef` becomes the `Agent` field of `anthropic.BetaSessionNewParams` in the `client.Beta.Sessions.New` call. The field name depends on the SDK release: Go SDK 2.16.0 and earlier spell it `OfBetaManagedAgentsAgents`, with a final "s".